When the agent in Anthropic's minimal chat demo is using a tool, the client is told over WebSocket with `{ type: "tool_use", toolName: string, toolInput: {...} }`. Completion of a query is marked by `{ type: "result", success: boolean }`. If an error occurs, the server sends `{ type: "error", error: string }`. All three go from server to client in Simple Chat App, the Claude Agent SDK example in the GitHub repository anthropics/claude-agent-sdk-demos.